**What would a launch design skill for Claude actually contain? I'd like to see the steps.**

A skill is a process written out as steps for Claude. An example skill named launch-design-process has five of them:

1. Lay out the requested artboards to the brand guidelines.
2. Use the approved quotes, numbers, and product lines word for word.
3. Cite where each one came from.
4. Apply the corrections from the first launch design.
5. List any wording that is Claude's own.

An artboard is one piece on the design canvas, such as a LinkedIn square or a one-pager for sales. Claude creates the skill from the chat where the first design was made, and you run it later by typing `/launch-design-process`.